Claude Compliance API integrations, which connect Claude to security and compliance tools, span eight categories named by Anthropic: DLP (data loss prevention), SASE (secure access service edge), data security, SIEM (security information and event management) and security operations, identity, eDiscovery, AI security posture management, and AI observability and telemetry infrastructure. Anthropic describes these as categories that enterprises rely on.